**`cma.anthropic.com/sandbox-node` label and taint on Amazon EKS**

`cma.anthropic.com/sandbox-node` marks the nodes meant for sandbox pods when self-hosted Claude Managed Agents runs on Amazon EKS with `platform: eks`. It is applied twice, as a label and as a taint:

```text
label: cma.anthropic.com/sandbox-node=true
taint: cma.anthropic.com/sandbox-node=true:NoSchedule
```

The node group that carries them must also have gVisor's `runsc` registered as a containerd handler, and the handler's name must be `runsc`. The chart then registers the `gvisor` RuntimeClass against that handler.